**Briefing: MCP tunnels enter research preview**

On May 19, 2026, Anthropic announced in the Claude changelog that MCP tunnels were available as a research preview. The entry carried a Beta label and listed API as the account type. Access was not automatic: an organization has to request it.

*What the feature is.* An MCP tunnel is a connection between Claude and an MCP server that lives inside an organization's private network. The changelog headline read "MCP tunnels are now available as a research preview," and the summary beneath it said that the preview "lets you connect Claude to MCP servers that live inside your private network."

*What the connection avoids.* Two things are not required. The organization does not open inbound ports, meaning ports that accept connections arriving from outside the network. It also does not expose its services to the public internet.

*What Anthropic says the result is.* According to Anthropic, this arrangement means that agents can reach internal systems while the services themselves stay within the enterprise boundary. The claim has two halves. One concerns reach: an agent gets to systems that sit on the private network. The other concerns location: those services remain inside the boundary while the agent reaches them.

*Status at a glance, as of May 19, 2026:*

- Release stage: research preview, labeled Beta
- Account type: API
- Access: by request